**Briefing: the Webflow SEO & Lead Generation – Automations.app plugin**

*What it is.* Webflow SEO & Lead Generation – Automations.app is a plugin listed in the Claude marketplace on claude.com. Its starting point is a Webflow URL. The plugin audits that address and turns the gaps it finds into practical changes. Those gaps fall under two headings. One is SEO (search engine optimization, the work of making pages easier to find through search). The other is lead capture (collecting details from visitors who may become customers).

*What it examines.* The review covers six areas of a Webflow site:

1. CMS page templates, the layouts used for content held in the content management system
2. Indexing, meaning the inclusion of pages in a search engine's records
3. Redirects, which send a visitor from one address to another
4. Mobile performance
5. Forms
6. Tracking

*What comes back.* The marketplace listing describes two outputs. The first is a set of prioritized fixes, so the recommended changes arrive ranked. The second is a verification plan for checking the work. The listing also states that a person can get both without needing an account.

*A disclosure to keep in mind.* The listing warns that results "may end with optional promotion for Automations.app or Poptin services." Such promotion is described as possible rather than certain, as optional, and as placed at the end of the results. A reader who meets a mention of Automations.app or Poptin services at the close of an audit is seeing something that the listing announces in advance.